The effort parameter controls thinking depth, latency, and cost, and a developer chooses a level for each workload. Effort steers adaptive thinking, the mode on models such as Claude Sonnet 5.5 in which the model decides how much to think. Extended thinking is a different mode that belongs to earlier Claude models: there the thinking amount is set manually through `budget_tokens`.